**`MessageCreateParams.builder()` for a structured request without local validation**

`MessageCreateParams.builder()` starts a Claude Java SDK request. Adding `outputConfig` with a schema class and `JsonSchemaLocalValidation.NO` makes it a structured outputs request that skips the SDK's local schema check, an option intended for compatibility issues. `build()` then returns `StructuredMessageCreateParams<BookList>`, typed to the static schema class.

```java
import com.anthropic.core.JsonSchemaLocalValidation;

static class BookList {
    public List<String> books;
}

void main() {
    StructuredMessageCreateParams<BookList> createParams = MessageCreateParams.builder()
        .model(Model.CLAUDE_OPUS_5_6)
        .maxTokens(2048)
        .outputConfig(BookList.class, JsonSchemaLocalValidation.NO)
        .addUserMessage("List some famous late twentieth century novels.")
        .build();
}
```